A call that lists an organization's set-up Claude Tag Slack workspaces authenticates with an API key. In the example for the Claude API's beta List Slack Workspaces method, `GET /v1/organizations/claude_tag/slack_workspaces`, that key is passed as a bearer token. The curl command wraps the header in double quotes so that the shell expands the `$ANTHROPIC_API_KEY` variable, and the header it sets is `Authorization`:

```bash
-H "Authorization: Bearer $ANTHROPIC_API_KEY"
```